**One encryption-key procedure, two clouds**

After a merger, a sports-highlights company has one team on Claude Platform on AWS and another on Claude Models on Google Cloud (Anthropic managed). Both supply their own encryption keys, and an engineer is trying to write a single script that registers a key, checks it and attaches it.

Customer-managed encryption keys (CMEK) are handled differently on the two platforms. On Claude Platform on AWS, the Admin API's external-key endpoints work, through Amazon's gateway with AWS-signed requests, and keys can also be registered and attached in the Claude Console. No external-key validate endpoint exists there, so the script should drop its checking call: a key is validated when it is attached to a workspace.

On Claude Models on Google Cloud (Anthropic managed), registering, verifying and attaching keys are done in the Claude Console, so that team follows Console steps.